It is the second week of school, and a long-term substitute has no test results, reading records or past quizzes for her class. She still needs a version of the lesson for students who are behind, and she has no idea whom to design it for.

Anthropic's `k12-lesson-differentiation` skill handles this in its ELA reference. When no diagnostic data is available, meaning no ORF (oral reading fluency) scores, running records, phonics screener results or exit ticket data, Claude is told to design for the most likely below-level student profile by grade band. The bands are K–2, where phonics or decoding gaps are possible; 3–5, where the default is a fluency ceiling; and 6–8 and 9–12 together, where the default is vocabulary and background knowledge gaps. After generating the plan, Claude is to ask her for formative data.